**Comparison: sending events to Bedrock sessions with and without S3 resources**

A Send Events request (`POST /anthropic/v1/sessions/{session_id}/events`) in the beta Managed Agents API on Amazon Bedrock tries to start the session's sandbox if none is running. The exception is a request that holds only `user.interrupt` events. How the request relates to the sandbox start depends on whether the session uses S3. An S3 resource here means an `s3_mount` or `s3_object` resource.

| | Session has an `s3_mount` or `s3_object` resource | Session has no S3 resource and no S3 skills folder |
|---|---|---|
| Waiting | The request does not wait for the sandbox. | The request can wait for the sandbox. |
| If the sandbox does not start | The request still succeeds. | The request can fail. |

With an S3 resource, a successful response therefore does not show that the sandbox started. Problems are reported by `session.error` events, which cover a failed mount, a failed copy, or a `working_directory` that cannot be created. These events can report other causes too, so those three cases are not a complete list. Messages that such a session accepted are kept if the sandbox does not start, and the client should not send them again.

The right-hand column has two conditions. It describes a session that lacks both an S3 resource and an S3 skills folder. There, a sandbox that does not start can make the Send Events request itself fail.